# Choosing a WP Repo Standard command

WP Repo Standard, a plugin in the Claude marketplace, has three headline commands for WordPress work. They cover beginning a plugin from wordpress-plugin-boilerplate, raising an existing repo to the standard of that boilerplate, and passing WordPress.org review. The state of your project decides which command fits, and the descriptions below follow the plugin's listing.

**Is there no plugin yet?** Use the new command.

```
/wp-repo-standard:new
```

It starts a WordPress plugin from wordpress-plugin-boilerplate. In doing so it renames everything, resets the version to 1.0.0, creates the GitHub repo, applies the protected-main settings for the main branch, and pushes.

**Does a plugin or theme repo already exist?** Use the adopt command.

```
/wp-repo-standard:adopt
```

This command takes the repo you have and brings it up to the wordpress-plugin-boilerplate standard. Its additions include ignore files, automatic versioned releases and a deploy workflow that has an on/off switch.

**Is the project headed for the WordPress.org plugin or theme directory?** Use the submit command.

```
/wp-repo-standard:submit
```

Submit prepares the plugin or theme for the directory and sees it through review. Its audit compares the code, the readme and the package with what reviewers flag.

**Is the project a theme?** The listing describes adopt and submit as working on a WordPress plugin or theme, while it describes new as starting a WordPress plugin.